A platform engineer at a retailer moved the company's Claude desktop configuration to a bootstrap server, a server whose response sets the app's configuration keys. His response never mentions telemetry, and he assumed that crash reports and usage analytics were still reaching Anthropic as before.

They are not. In Claude Desktop on third-party (3P), `disableEssentialTelemetry` and `disableNonessentialTelemetry` each default to `false`, so both categories are normally on. A bootstrap server reverses that: both keys count as `true` until the server's response sets them.

To restore crash reports, error stack traces, and performance timings, his response has to set `disableEssentialTelemetry` to `false`. Product analytics needs both keys set to `false`, because `disableEssentialTelemetry` also stops analytics when it is `true`. Setting only `disableNonessentialTelemetry` to `false` would leave the other key counting as `true`.